`cache_miss_reason` names a single divergence per response, and it is always the earliest one. Claude API cache diagnostics, which compares a request with its predecessor to explain prompt cache misses, does not list every difference between the two. Other changes further along in the prompt might exist without being shown, because the first one hides them. The reported problem should be fixed first, after which a later divergence may become visible.